Last month Dana, a financial analyst, got a replacement laptop and carried her Claude Desktop work over with an export from the old one. Her company is about to move Claude Desktop from its cloud provider to Claude Enterprise, and she wants her weekly scheduled report and a few projects she set up but hasn't used yet to arrive intact.

Her new laptop needs a newer version than the general minimum of 4.16336.0. When a user moved to a new computer with a Claude Desktop export, IT should update that computer to Claude Desktop 5.11492.0 or later before making the configuration change. Releases older than that leave three things from the export behind: its scheduled tasks, its projects that have no sessions, and the project instructions the user accepted. Dana's report and unused projects fall into the first two groups.